**W3C trace context propagation in the Agent SDK**

W3C trace context propagation is the Claude Agent SDK's automatic way of linking an agent run to your application's trace. When you call `query()` while an OpenTelemetry span is active, the SDK injects `TRACEPARENT` and `TRACESTATE` into the environment of the Claude Code CLI subprocess. The CLI reads them and makes its `claude_code.interaction` span, which wraps one turn of the agent loop, a child of your span. Injection is skipped if you set `TRACEPARENT` yourself in `options.env`. Tracing is in beta.